**When does Claude's edge limit ever matter?**

*I've done vision work for years and expected max side length to be the main constraint. Which images does it really govern on the Claude API?*

Only elongated ones, such as panoramas or tall phone screenshots. Nearly all other photos and screenshots hit the visual token limit first, and that limit sets their final size. The reason is that tokens grow with area: `⌈width / 28⌉ × ⌈height / 28⌉`. On the standard resolution tier (1,568 px, 1,568 tokens), a 4000×500 panorama scaled to 1568×196 costs just 56 × 7 = 392 tokens, so the edge is the binding limit. A 1920×1080 screenshot is held back by tokens and ends up at 1456×819, short of the maximum edge.